What goes after the `@` when installing a Claude Code plugin from a third-party marketplace (an author's own plugin catalog, which Anthropic doesn't review)? The repository in `<owner>/<repo>` form is what `/plugin marketplace add` takes. The install command wants the marketplace name:

```
/plugin install <plugin>@<marketplace-name>
```

That value comes from the marketplace's `.claude-plugin/marketplace.json` file, where it is the `name` field.